**What does Anthropic's clinical-trial-protocol skill put in the protocol summary, and how long is it?**

In the clinical-trial-protocol skill from the anthropics/healthcare GitHub repository, the Step 2 subskill, "Clinical Protocol Foundation," tells Claude to generate Section 1 of the protocol, titled PROTOCOL SUMMARY, at a target of 150 lines. It has three components, each with its own length target:

- Section 1.1, Synopsis: 50 lines
- Section 1.2, Schema: 30 lines
- Section 1.3, Schedule of Activities (SoA): 50 lines

The Synopsis is a table of key study facts, the Schema is a text-based flow diagram, and the SoA is a table of procedures by visit. The skill's output is a preliminary protocol only and does not constitute FDA or IRB approval.